The first attempt at a subtitle-timing agent for a film festival stalled on one question: in which request do you say what the agent may use? Its developer kept looking for that setting in the call that starts a run.

In Claude Managed Agents (beta, header `anthropic-beta: managed-agents-2026-04-01`), tool configuration belongs to the agent and is set when the agent is created. The `tools` array sits at the top level of the JSON body sent to `POST https://api.anthropic.com/v1/agents`, next to `name` and `model`:

```json
{
  "name": "Subtitle Timer",
  "model": "claude-opus-5-6",
  "tools": [
    {
      "type": "agent_toolset_20260401",
      "default_config": { "permission_policy": { "type": "auto" } },
      "configs": [
        { "name": "web_fetch", "enabled": false },
        { "name": "web_search", "enabled": false }
      ]
    }
  ]
}
```

The agent must exist before any session, which then refers to it by ID. A session can override `tools` for that session only, through the `agent_with_overrides` form of `agent`. The `auto` policy shown can pause a tool call for approval: answer `deny` when nobody is watching, and never `allow` every paused call.